Board-game rulebooks are the raw material for a rules-referee bot built on Claude. When a ruling in the eval looks wrong, its developer reads the player's question in the report, then hunts through a downloads folder for the matching rulebook.

In the `/claude-api hillclimb` workflow, a document or image fed into a case is declared on that case's row in `results.jsonl`, the file with one line per case per rep. The row gains an `attachments` key:

```json
"attachments": [{"kind":"pdf","ref":"baseline/inputs/case_3.pdf","alt":"source doc"}]
```

The full report viewer places the file above the first user turn, so the rulebook comes before the question, and a `pdf` opens in the browser's native viewer. The `ref` is relative to the flow root, the directory containing `baseline/`. Files larger than about 2 MB remain download links, and the lite report doesn't render the attachment, so there he opens the path directly.